# Audit Checklist: Constants in a Cost Estimator Built for Claude Opus 4.5

An internal Python estimator often outlives the model that it was written for. These three constants came from a tool built around Claude Opus 4.5:

```python
MODEL = "claude-opus-4-5"
WORDS_PER_MILLION_TOKENS = 750_000
CACHE_READ_SHARE = 0.10
```

**☐ `MODEL`: check it against the calendar.** Claude Opus 4.5 was released on November 24, 2025. Its deprecation date, November 23, 2026, falls one day short of a year later, and retirement follows on January 22, 2027. Forecasts that extend past retirement need another model, and the recommended one is Claude Opus 5.6.

**☐ `WORDS_PER_MILLION_TOKENS`: tie it to a tokenizer.** About 750k words per 1M tokens holds for models that predate Claude Opus 4.7. The tokenizer introduced with Claude Opus 4.7, which is the current one, fits roughly 555k words or 2.5M Unicode characters in 1M tokens. Left unchanged, the constant would undercount tokens for text on the current tokenizer: 300,000 words is about 400k tokens under the old ratio and about 540k under the new one.

**☐ `CACHE_READ_SHARE`: make it a per-model value.** A prompt cache read is priced as a fraction of the model's base input price, and the fraction differs:

| Share | Models |
| :-- | :-- |
| 10% | Claude Opus 4.5 |
| 5% | Claude Opus 5.6, Opus 5.5, Sonnet 5.6, Sonnet 5.5 |
| 2.5% | Claude Fable 5.2, Mythos 5.2, Fable 5.1, Mythos 5.1 |

Applying 0.10 to the $4 base input price of Claude Opus 5.6 would predict $0.40 per million tokens, twice the $0.20 that a 5% share yields.